**Desktop extensions stopped loading in Claude Desktop**

An accountant opens Claude Desktop and finds that the add-ons she uses every month-end are gone. Her IT contact confirms that nobody has touched the managed settings in a year.

The untouched settings are the problem. Claude Desktop v1.40609.0 (2026-08-27) deprecated two key names that govern desktop extensions:

| Old key | New key |
| - | - |
| `isDxtEnabled` | `isDesktopExtensionEnabled` |
| `isDxtSignatureRequired` | `isDesktopExtensionSignatureRequired` |

The old names were accepted until October 7, 2026, 12:00 PM Pacific Time. After the cut-off they are unreadable, so extensions are disabled, or only signed extensions load, until the name is updated. The IT contact renames whichever old keys appear in the managed configuration and redeploys it. A fleet where only unsigned extensions disappeared should be checked for the same old names.